**Are search, bash, editor and code execution the whole built-in lineup?**

*Those four are the ones I keep seeing in Go examples for Claude, so I assumed everything else has to be hand-built.*

There are more. The Anthropic Go SDK also ships these version-suffixed tool params:

- `WebFetchTool20260318Param` for web fetch; setting `UseCache: anthropic.Bool(false)` bypasses the cache
- `MemoryTool20250818Param` for the memory tool
- `ToolSearchToolBm25_20251119Param` for BM25 tool search
- `ToolSearchToolRegex20251119Param` for regex tool search

Each one is wrapped in a `ToolUnionParam` using its matching `Of*` field. Web fetch and memory can be declared without `Name` or `Type`. The two tool-search params differ: their `Type` is a string enum that you are required to set.